Formatting is the job of a hook that Aisha wrote for her team's Claude Code setup. In desktop app sessions that use a separate copy of the project, the hook touches files in the main folder and misses the ones Claude just edited.

The separate copy is a git worktree, a directory with its own files and branch. In a worktree session started from the desktop app, hook commands generally run in the main checkout's root, and `${CLAUDE_PROJECT_DIR}` points there, though some sessions, such as SSH on a repository subfolder, use the worktree. To reach the files Claude is working on, Aisha's hook should read the worktree's path from the `cwd` input field.

Instructions follow a different route than hooks. `CLAUDE.md` files and `.claude/rules/` still load from the worktree, so the versions in that folder are the ones the session uses.